**Handing over paperwork found after setup**

A quality engineer finished setting up her plant's profile last month. She has since found several more documents on a colleague's drive and would like them considered, without the earlier answers being overwritten by whatever the new files happen to contain.

The Claude for Manufacturing plugin allows for this. Its onboarding skill accepts a drop of documents during setup, and the config profile, the stored record of the plant's setup, lists them under `### Documents read at setup`. The contract in `config-profile.md` covers a later drop, when the user says "here's more": the new documents add rows to `### Documents read at setup` and touch only what they were confirmed to change.

This follows from the contract's wider rule that a reconfigure never wipes unrelated configuration. Her files are added as new rows, and a stored value changes only where she confirms that change.